A company whose Claude API bill is nearing its monthly spend cap and a company whose traffic keeps hitting rate limits follow the same route to get more room. Each opens the Claude Console, goes to platform.claude.com/spending/rate-limits and selects **Request tier increase**. If the matter can't wait, support.claude.com reaches Anthropic support, which can raise limits too. The button name differs on Claude Platform on AWS, where it reads **Request higher limits**.